Jamal supervises a warehouse shift and reads most messages on a short break. When he looks up a rule for one of his crew, he needs the verdict at the top and the reference somewhere predictable.

The output template of the policy-lookup skill in Anthropic's human-resources plugin is laid out that way. It is a markdown document headed with the topic, followed by five parts:

```markdown
## Policy: [Topic]

### Quick Answer
### Details
### Exceptions / Special Cases
### Who to Contact
### Source
```

Quick Answer is a direct reply of 1-2 sentences. Details explains the policy in plain language, and Exceptions / Special Cases holds the edge cases. Who to Contact names the person or team for questions beyond what is documented. Source gives the document name, page or section. Jamal can read the first part on break and return to the rest later.